Explaining why two systems differ is hard when each eval task bundles several skills. If passing depends on retrieval, reasoning and formatting together, a break in any single one yields a score of 0, and that zero does not reveal the cause. Combined tasks still work for a headline end-to-end figure, so they need flagging when the user's goal is diagnosis. This reasoning appears as "one capability per task" in `references/audit.md`, the audit checklist of the eval-audit-and-sweep skill in Anthropic's cwc-workshops repository.